**Looping over Claude API list results in PHP**

A loop written as `foreach ($client->models->list() as $x)` hands back pages, which surprises PHP developers who expect `$x` to be a model. List calls in the Claude API PHP SDK return a page, and iterating over that object moves from page to page. Reading just what the current page holds is the job of `getItems()`. Walking through all items across pages is done with `pagingEachItem()`.

```php
$page = $client->models->list();

$currentPageOnly = $page->getItems();

foreach ($page->pagingEachItem() as $model) {
    echo $model->id, "\n";
}
```